A mistyped endpoint ID and a feature that was never switched on produce the same status from Claude API organization webhooks, the beta feature for registering URLs that receive events about your organization. That status is `404`, and these questions cover every cause:

1. Does the request carry `anthropic-beta: webhooks-2026-10-07`?
2. Has Anthropic turned organization webhooks on for your organization?
3. Is HIPAA readiness enabled? Such an organization can't use the feature.
4. Is the credential a kind that `/v1/organizations/webhooks` accepts?
5. Does `webhook_endpoint_id` belong to an endpoint in your organization?